**How do I work out whether a chat ID is wrong or the chat is really gone?**

*The Compliance API gave me this:*

```text
Chat conversation not found: 'claude_chat_01H5CWunD7RpVJ5bHa8RCkja'
```

This 404 `not_found_error` says the ID matches no chat that your key can read. There are three possible causes: an earlier Compliance API call hard-deleted the chat, your organization's retention policy removed it, or it belongs to an organization the calling key cannot read.

Check the ID in the Activity Feed against a recent `claude_chat_created` or `claude_chat_viewed` activity. If a recent activity confirms the ID and the read keeps failing, the chat was hard-deleted (through the API or by retention-policy expiry) or sits outside your key's scope. A user's delete in claude.ai is not a cause, since those chats stay readable.